Fine-grained tool streaming works with six models from the Claude 4 series. The feature lets the Claude API send a tool's input as it is generated, unbuffered and unvalidated. Four of the six are Opus models: `claude-opus-4-8`, `claude-opus-4-7`, `claude-opus-4-6` and `claude-opus-4-5-20251101`. The other two are the Sonnet model `claude-sonnet-4-6` and the Haiku model `claude-haiku-4-5-20251001`.